**Reference material for Claude Opus 5: what each resource answers**

Anthropic keeps several kinds of reference material for Claude Opus 5 (`claude-opus-5` on the Claude API), and each one serves a different question. Two are specific to this model, and others cover Claude models as a group.

The first model-specific resource is the system prompt, meaning the standing instructions given to a model ahead of a conversation. The one that Claude Opus 5 runs with on claude.ai and in the Claude apps is public. It appears in the system prompts release notes, under the model's own anchor: https://platform.claude.com/docs/en/release-notes/system-prompts/overview#claude-opus-5.

The second is the system card. Despite the similar name, it is a separate document with a separate purpose: it records the safety evaluations carried out on Claude Opus 5 and the deployment decisions made for it. It is hosted on Anthropic's main site at https://www.anthropic.com/claude-opus-5-system-card, whereas the system prompt sits on platform.claude.com.

A third resource spans the whole model family. The "Model deprecations" page, at https://platform.claude.com/docs/en/about-claude/model-deprecations, gives lifecycle status and retirement commitments for every Claude model. It matters for Claude Opus 5 because that model, released July 24, 2026, has the status Active (legacy) and will retire not sooner than July 24, 2027. Claude Opus 5.6 is the current Opus model.

A reader curious about the instructions behind Claude Opus 5 in the Claude apps therefore opens the release notes. Someone asking how it was tested for safety opens the system card, and someone planning how long to rely on it opens the deprecations page.